Confusing a configured connector with a working one destroys trust, according to the setup instructions for Anthropic's product-legal plugin. An entry in `.mcp.json` only makes a connector available; it counts as connected when it responds. Claude is therefore told never to mark ✓ from configuration alone and to use it only after a test call, like a simple MCP list or search, succeeds. If no test is possible, the mark is ⚪ "configured but not verified" with a one-line how-to. A connector that isn't found is marked ✗, with the manual fallback and connection steps. The rules appear in the `cold-start-interview` skill of anthropics/claude-for-legal.